To save time, a developer at a farming cooperative plans to rerun setup in the same folder, with the same name, that holds the deployment connecting Claude to the grain-pricing server. Only the certificate choice would be different.

For an MCP tunnel in Claude Enterprise, a certificate option change runs two installs side by side, so the second install needs its own identity. Two choices come before setup:

* **Name:** She chooses another install name and uses it in each step and command for the second install. Where a command shows `mcp-tunnel`, she puts the new name in its place.
* **Directory:** She works in a new directory, so that the first install's files aren't overwritten.

The first install keeps its own name and directory, and she needs both later, because removing the first install is done with them.